**The `Remote Control disconnected` line in Claude Code**

`Remote Control disconnected` opens the transcript line that Claude Code writes when it stops Remote Control because it couldn't refresh your saved claude.ai login. The same reason also appears in a warning. The middle part of the message names the cause, as `Claude.ai login was rejected` does here:

```text
Remote Control disconnected — Claude.ai login was rejected — run /login, then /remote-control
```

Only the Remote Control connection ends. The local Claude Code session keeps running without it.